# How to submit a statement to the Snowflake SQL API v2

These steps follow `references/api.md`, the endpoint reference in the snowflake-api skill of the Snowflake plugin. That plugin belongs to Anthropic's claude-tag-plugins GitHub repository, which connects @claude to SaaS services.

**1. Build the URL.** Send a POST to `/api/v2/statements` under the base URL `https://${SNOWFLAKE_ACCOUNT}.snowflakecomputing.com`.

**2. Set the four required headers.** They are `Authorization: Bearer ${SNOWFLAKE_TOKEN}`, `Content-Type: application/json`, `Accept: application/json` and `User-Agent: <name>/<version>`. Snowflake rejects a request that has no User-Agent.

**3. Write the body.** Only `statement` is required. It holds one SQL statement, or several separated by `;` when `MULTI_STATEMENT_COUNT` is used.

```json
{
  "statement": "SELECT ...",
  "timeout": 45,
  "database": "MY_DB",
  "schema": "PUBLIC",
  "warehouse": "MY_WH",
  "role": "ANALYST",
  "bindings": { "1": {"type": "TEXT", "value": "abc"} },
  "parameters": { "TIMEZONE": "UTC", "QUERY_TAG": "sql-api", "MULTI_STATEMENT_COUNT": "1" }
}
```

The session context fields `database`, `schema`, `warehouse` and `role` fall back to the user's defaults. They are case-sensitive only for an object created with a quoted lowercase name. The `bindings` object maps 1-indexed string keys to `{type, value}`, and every value in `parameters` is a string.

**4. Choose query parameters.** Pass a UUID as `requestId` for idempotency, and add `retry` set to `true` to dedupe against an earlier `requestId`. Setting `async` to `true` returns `202` at once. The `nullable` parameter defaults to `true`, which delivers SQL NULLs as JSON `null`, while `false` delivers the string `"null"`.